**One hill-climbing round, followed from start to finish**

Suppose round 2 of `/claude-api hillclimb` has just ended and round 3 is starting. The loop is raising a Claude-powered app's score on a fixed eval whose cases are divided into train and test sets. Under a typical approach, the round proceeds in this order.

1. **Read.** A fresh analyzer, started for this round, studies transcripts. Each is a file named `traces/<id>_rep<k>.json`, where `<id>` is the case and `<k>` numbers the repetition. The folder has one for every rep of every case, yet the analyzer's share is limited to train cases.
2. **Propose.** The analyzer suggests exactly one change. It must be big enough to stand out above the noise floor, the score variation that the eval shows from run to run. A new rule or a rewritten section qualifies. Rephrasing a single line does not earn a round.
3. **Record and apply.** The analyzer's explanation of what changes and why goes into `v3/change.md`. The edit lands in the codebase, and the literal diff is kept as `v3/change.patch`. `baseline/` has neither file.
4. **Rerun.** The full case set runs again, not a subset.
5. **Report.** A status table is posted.

When the report builder next runs, in its full or lite form, `trajectory/scores.tsv` includes a column for round 3. Each case's entry there is its mean on the primary metric, so reading across the columns shows how that case moved from the baseline onward.

With a cap of 8 rounds, as in this example plan, five remain available after this one.